**Entering a Zoom meeting as a bot without logging in**

To get a Linux bot into a Zoom meeting as a user without login, the developer supplies a meeting number, a user name and a password. Exact field names should be checked against the Meeting SDK version in use, as the Meeting SDK Linux guide in the partner-built Zoom plugin cautions. In its pattern the three values fill the `withoutloginuserJoin` member, the user type is `SDK_UT_WITHOUT_LOGIN`, and the completed `JoinParam` goes to `meeting_service->Join(join_param)`.

```cpp
JoinParam join_param;
join_param.userType = SDK_UT_WITHOUT_LOGIN;
auto& params = join_param.param.withoutloginuserJoin;
params.meetingNumber = meeting_number;
params.userName = "Transcription Bot";
params.psw = meeting_password;

meeting_service->Join(join_param);
```